"Why do our soil-sample analyses still hit the ordinary time limit?" asks a developer at an environmental testing lab. He expected his agent's slow calls to an MCP server to run as long jobs.

The feature he wants is MCP Tasks in Claude Managed Agents (beta, header `managed-agents-2026-04-01`), where an MCP server runs a call that can outlast the usual MCP tool time limit. He should check three requirements:

1. The session has async tools.
2. The MCP server supports the MCP Tasks extension.
3. The MCP server supports protocol version `2026-07-28`.

Meeting all three does not turn every call into an MCP Task. The MCP server determines which calls become tasks, so if the analysis call still runs as an ordinary call, that decision was made on the MCP server.